The ML-DSA-65 key is left out of the required signers for any Access Transparency log checkpoint fetched before February 12, 2027. A second date rule covers the ECDSA keys: on the switch date of a planned rotation, the verifier requires the old key or the new one, going by whichever the checkpoint names. Both rules apply to newly fetched checkpoints (signed commitments to the log) of the transparency log, a beta feature read through the Compliance API, and they adjust the signer list taken from Anthropic's Published key fingerprints table.